Every morning, a mobile developer named Tomás removes the `claude-pr-steward-watching` label from each new pull request, one at a time, because he prefers to handle his own branches. The label marks a pull request that PR Steward is watching. PR Steward is the Claude Code agent that pushes commits for review feedback and attempts to fix failing checks and merge conflicts on GitHub.

One personal setting can replace that routine. Tomás goes to **PR Steward** in **Settings > Code** on claude.ai (https://claude.ai/settings/claude-code#pr-steward) and selects how much PR Steward does on all the pull requests that he opens. There are four options:

* **Off**
* **Only when tagged**
* **Act on its own**
* **Customize**

Changing the setting requires a connected GitHub account, so Tomás needs that in place first. With **Off** selected, PR Steward starts only when Tomás asks for it himself.